**Our plant hasn't hooked up any systems yet. I assume I can't use `inspection-to-capa` from Claude for Manufacturing until our ERP is connected?**

You can use it now, because the skill requires no connector. Where Microsoft 365 and the ERP (Oracle NetSuite or Infor M3) are connected, it reads them. Where they are not, it runs on pasted findings and file exports.

The skill is meant to be used when someone says "run the CAPA chain," "take this nonconformance through to an 8D," or "inspection to CAPA," or asks for the full corrective-action workflow in other words. CAPA here refers to the corrective action taken on a quality problem, and the 8D is the eight-discipline report that documents it.